Which parts of a tuning diff can be turned down, and which repair a real fault? After an eval hill-climb on a Claude-powered app, the owner needs that answer per change. An edit that raised the score as a matter of judgment may be declined, and it gets the tag `[TUNE]`. An edit that mends something broken, such as a parameter the target model errors on, gets `[REQUIRED]`. The final report of `/claude-api hillclimb` puts one of these tags on each applied change.